When Claude installs packages or runs tests in Claude Code, it does so with shell commands on your computer, and out of the box those commands have your own reach: every file you are able to edit is open to change, and every website or server you are able to contact is open to them as well. To narrow that reach, Claude Code can have the operating system impose limits on those commands as they run. The feature that does this is called Bash sandboxing, and it isn't active by default; you have to enable it.